Sim Francisco, a digital twin of San Francisco's population that placed second at Anthropic's June 2026 Build Day hackathon, had its entire front end and back end written by Claude Opus 4.8. The model also verified the backend's behavior end to end. As a check on the model's work, the team had Claude work alongside a verifier and an adversarial agent to build a backend that reproduced the city's real demographic distributions.